When the backup model doesn't need special settings, a Claude API request can leave the pick to Anthropic. The refusal's category then decides the model, under rules that Anthropic sets for each model and may revise. Only one hop is made, and a decline from that model is returned as the response. The cost is control: with no entry to fill in, you can't adjust the backup's settings unless you switch to a list of named models. This mode of the server-side fallback beta is `fallbacks: "default"`, available with header `server-side-fallback-2026-07-01`.